Two different names can point to the same Claude model once aliases resolve, and a retry chain on the Claude API may not repeat a model that way, whether it duplicates the requested model or another entry. Candidates are further limited to the permitted fallback models of the requested model. Compatibility is tested before anything runs, by treating the request, with resolved settings, as if it were sent directly to every named model. Forcing a tool therefore requires that all of them accept it. These checks apply to the `fallbacks` list of server-side fallback (beta).